Someone who wants to learn Claude Code, Claude Cowork, the Claude Developer Platform, or Claude in general can study material from Anthropic without paying for it. That material comes as courses, lessons, tutorials, and use cases, and it extends to other topics as well. The site that holds it is called Claude Academy, and its address is academy.claude.com.